Priyanka builds internal dashboards and has two files of timing data from Anthropic's Claude Cookbooks, `sweep.jsonl` and `baseline.jsonl`. She needs to know which columns describe how an attempt was set up, so that she can group like with like.

The cookbook's `latency_stats.py` has a `Sweep` that reads these files, and among the fields it reads are the ones she wants. `round` says which round an attempt belongs to. Six `Config` fields describe the setting: `model`, `effort`, `thinking`, `speed`, `loop` and `commentary`. A further field, `caching`, is "on" in `sweep.jsonl` and "off" in `baseline.jsonl`.

The `caching` field has a specific job. The latency optimization notebook, in its part headed "Prompt caching", uses it to compare the baseline with and without caching. Priyanka can split her chart on that same field to set the two cases side by side.